**Writing a skill that shares Claude with other skills**

More than one skill can be loaded by Claude at the same time, so an author cannot count on a skill being active alone. For this reason Anthropic's skills guide advises building each skill, a folder of instructions centered on `SKILL.md`, to function well next to others and to avoid assuming it is the sole capability Claude has. The guide's name for this design principle is composability.